**Does Claude Opus 4.7 reason on its own like the Claude 5 models, or must I ask?**

*Experienced with Opus 5, now maintaining an older service.*

You must ask. Claude Opus 5 thinks adaptively by default, but on Claude Opus 4.7 and Claude Opus 4.8 thinking stays off when the Messages API request has no `thinking` field. Turn it on like this:

```json
{"model": "claude-opus-4-7", "thinking": {"type": "adaptive"}}
```

With `"adaptive"`, Claude determines whether and how much to think. Both models also accept `"disabled"`, which makes the off state explicit. Don't reach for `"enabled"` with `budget_tokens` just because these are 4.x models: extended thinking returns a 400 error on Opus 4.7 and Opus 4.8.